**Does the SDK's automatic resuming cover everything, including my nightly batch jobs?**

Batches are one of the exceptions. For Resumable Messages, the beta Claude API feature (header `resumption-2026-10-08`) that continues a paused turn with a token, automatic resuming means that the SDK's tool runner and thread helper resume a turn for you.

It doesn't apply in three cases:

- token counting
- the Message Batches API
- requests where you set `thread` yourself (`Thread` in C# and Go) without the thread helper

For your nightly jobs, a batch request that enables Resumable Messages can still pause, but you resume that turn yourself by sending its token back in a later batch. Automatic resuming also doesn't work with the SDK's fallback middleware.